**I'd like to loop over an agent's sessions in Python and keep their workspaces from aging out. What arguments does the update call need?**

Only the session ID. On a self-hosted Claude Managed Agents server, an update with no changes resets a session's idle time. With the Python SDK pointed at your server, filter the list by agent and idle status, then update each session:

```python
client = Anthropic()

for session in client.beta.sessions.list(
    agent_id="agent_local_011CYm1BLqPXpQRk5khsSXrs", statuses=["idle"]
):
    print(session.id, client.beta.sessions.update(session.id).updated_at)
```

Replace the agent ID with your own. Each printed line pairs a session ID with the `updated_at` value that the update returned. Run the loop as an administrator. If the agent is paused, hold off until its status is `paused`, and run the loop just before you unpause.